**Q: I saw a link to "Turning conversation into knowledge: how Slack builds human-agent teams." What is it, and is it a standalone piece?**

It belongs to a series. The article is a conversation between Anthropic and Jaime DeLanghe, Chief Product Officer at Slack, and it is the second post in Anthropic's series on building human-agent teams, meaning teams in which people and AI agents share the work. The first post covered what Anthropic learned from building teams with multiplayer AI inside its own company. This second one turns to Slack, which Anthropic describes as a company that was thinking about human-agent teams long before AI arrived, and it collects DeLanghe's best practices for building such teams and spreading the new ways of working.